**When a connector tool skips the automated check**

Setting a connector tool to "Always allow" lets it run with neither a prompt nor an automated risk check, unless the connector marks it as destructive (a tool that deletes data, for instance), in which case it still gets checked or you are asked first. "Needs approval" tools also run unprompted, provided the check doesn't flag the action as risky. "Always ask" still prompts, and "Blocked" still denies. This is how Claude Cowork behaves in Auto mode, labeled "Automatically approve."